`between_tools` is the `thinking` type that turns off up-front thinking on Claude Sonnet 5.5 (`claude-sonnet-5-5`). Up-front thinking is the thinking that comes ahead of the response. Send the type in a Messages API request at an effort level (`output_config.effort`) of `high` or below:

```json
{"thinking": {"type": "between_tools"}}
```

The type accepts no other field next to it. On this model, the `disabled` type is not an alternative, because the API answers it with a 400 error.